**`/System/Volumes/Data/mnt` as the target of `/mnt` on macOS**

`/System/Volumes/Data/mnt` is the directory that `/mnt` links to in the macOS memory setup for a self-hosted Claude Managed Agents worker (beta on the Claude API). It holds the `memory` directory where stores are mounted. Another location is allowed, provided you change the path in the `/etc/synthetic.conf` line to match. Anthropic has tested only this location, on macOS 26.7.1 with the `ant` CLI worker.